One find-and-replace is all a car-wash chain's developer expects to need: swap the old model name for the new one in the membership chatbot's two deployments. One calls the Claude API, and the other goes through Amazon Bedrock.

For the Claude API deployment, moving from Claude Fable 5.1 to Claude Fable 5.2 does use a plain name swap, shown here in Python:

```python
model = "claude-fable-5-1"  # Before
model = "claude-fable-5-2"  # After
```

`claude-fable-5-2` is the model ID on every platform except Amazon Bedrock. The Bedrock deployment differs in two ways. It sends an inference profile ID, such as `global.anthropic.claude-fable-5-2`, in place of the plain ID. It must also call the `bedrock-runtime` endpoint, the only Amazon Bedrock endpoint that serves Claude Fable 5.2. Each deployment therefore needs its own configuration value.